**Tracing the inputs of a Python worker: one key, one ID, one directory**

A Claude Managed Agents (beta) self-hosted worker built on the Python SDK needs three things from its host before it can serve a custom tool, which is a tool your own code runs. The program below shows where each goes.

```python
import asyncio
import os
from anthropic import AsyncAnthropic, beta_async_tool
from anthropic.lib.environments import EnvironmentWorker
from anthropic.lib.tools.agent_toolset import beta_agent_toolset_20260401


@beta_async_tool
async def get_build_status(build_id: str) -> str:
    """Look up a build by build ID."""
    return f"Build {build_id}: passed"


async def main() -> None:
    environment_key = os.environ["ANTHROPIC_ENVIRONMENT_KEY"]
    environment_id = os.environ["ANTHROPIC_ENVIRONMENT_ID"]
    async with AsyncAnthropic(auth_token=environment_key) as client:
        await EnvironmentWorker(
            client,
            environment_id=environment_id,
            environment_key=environment_key,
            workdir="/workspace",
            tools=lambda env: [*beta_agent_toolset_20260401(env), get_build_status],
        ).run()


asyncio.run(main())
```

**The environment key** is read once from `ANTHROPIC_ENVIRONMENT_KEY` and used twice: the client takes it as `auth_token`, and the worker takes it as `environment_key`. No Claude API key appears in the program. The environment key is enough to authorize posting custom tool results, so the API key stays away from this host.

**The environment ID** comes from `ANTHROPIC_ENVIRONMENT_ID` and has a single destination, `environment_id`.

**The directory** is `/workspace`, passed as `workdir`. It must be in place by the time the worker starts, so create it beforehand.

The imports follow the same division of labor. The client and the decorator come from `anthropic`, the worker class from `anthropic.lib.environments`, and the built-in toolset from `anthropic.lib.tools.agent_toolset`.

What `get_build_status` can touch is decided outside this program. Running in the sandbox, it is confined to the internal services, credentials and network egress that you configured there.